Some tasks are common to finance analysts whatever their specialty: researching markets and competitors, financial modeling, and creating and quality checking PowerPoint templates. Anthropic's set of five finance plugins for Cowork separates this baseline work from function-specific work, which is handled by four plugins for particular finance roles. The baseline workflows belong to the financial analysis plugin.